So that any static host can serve it, the built Canopy project management app consists of one `index.html` and an `assets/` folder of JavaScript and CSS bundles, each carrying a content hash for cache busting. Single-page routing and the browser's back and forward buttons must behave correctly, and CORS issues and external runtime dependencies are ruled out. The files land in `dist/` after this command runs:

```bash
npm run build
```

The Canopy build plan, `prompts/canopy/BUILD_PLAN.md` in Anthropic's archived re:Invent 2025 demo repository, sets these conditions.